Words in a PDF can be highlighted, underlined or struck through when Claude annotates the document with a user. Besides the plain highlight, underline and strikethrough types, there is a fourth option, `highlight_text`, which locates the text by itself and is the preferred choice. Together these make up the text markup group of annotation types available in `/pdf-viewer:annotate`, a command from the PDF Viewer plugin in the anthropics/knowledge-work-plugins repository.